Plugin-dev's skill-development skill lays out progressive disclosure for Claude Code plugin skills as a division of content across locations. Core concepts stay in SKILL.md. Detailed docs go in `references/`, working code goes in `examples/`, and utilities go in `scripts/`. Its checklist also requires that SKILL.md reference these resources.